**One conversation covering a document, workbook, deck, and inbox**

Work on a report in Word may involve an open Excel workbook, a PowerPoint deck, and an Outlook inbox at the same time. All four can be part of one conversation with Claude. The reason is that context is shared between Claude for Excel, PowerPoint, and Outlook and Claude for Word, Anthropic's Microsoft Word add-in for Pro, Max, Team, and Enterprise plans.